**I've been doing QA for years and every tool spells its statuses differently. When setting a case result in a TestDino manual run, which spelling should I send?**

Send the canonical value. The `updates.result` field in TestDino's manual-run tools accepts a result in display form or in canonical form, but the testdino-manual-runs skill in the TestDino plugin says canonical values are safest. The ones it names are `passed`, `failed`, `blocked`, `skipped`, `retest` and `untested`.

Display forms are not ruled out, since the field takes both. The skill simply recommends the canonical lowercase values as the safer choice. Changing a case's result is one of the jobs of the `update_run_test_case` tool.